An SDK client for Claude API version `2026-10-21` holds exactly one credential. The reason is the `Authorization` header: authentication tokens already used it, and API keys have now joined them there as `Bearer <key>`. Python v1, TypeScript v0 and C# v12 worked another way. A client in those versions that had a key and a token sent the two side by side, each in a header of its own.